**Q: Which piece of `docket-watcher` writes files, and what files?**

That is `tracker-writer`, which the `docket-watcher` template in Anthropic's anthropics/claude-for-legal repository designates as the Write-holder among its three isolation tiers. It has the `Read`, `Write` and `Edit` tools and no connectors. It produces two files:

```
./out/docket-report-<date>.md
./out/deadlines.yaml
```

The first is the narrative docket status report, and the second is the structured deadline feed.

The `tracker-writer` tier never sees raw filings. The template treats court filings as untrusted input, since a filer can embed instructions aimed at the agent. Only the `docket-reader` tier touches them, and that tier has no write tools.